**Carry the full reply forward, not only its text (compaction in Rust)**

Rebuilding conversation history from the string that `message.text()` returns loses something under the compaction beta of the Claude API: the compaction blocks in the reply are not part of that text. A Rust program avoids the loss by declaring its beta parameters with `let mut params`, sending them by reference, and feeding the complete response back in:

```rust
let message = client.beta().messages().create(&params).await?;
params = params.add_message(message);
```

In the Claude API Rust SDK, the call that preserves those blocks is `add_message(message)`.